**Handles on MCP servers without user accounts**

Handles on an MCP (Model Context Protocol) server work for anyone who holds them when people don't have their own accounts. A handle is the ID that a tool returns for a new record and that Claude sends back later. Such a server should take two precautions: generate handles that are hard to guess, and set a time limit on them. In Python, `uuid.uuid4()` produces hard-to-guess values:

```python
import uuid

event_id = str(uuid.uuid4())
```